Criterion weights in a trade study are someone's judgment call. A person chose to give cost 30% and weight 25%, and if nobody varies those numbers, the recommendation conceals exactly how much the choice of weights drove the outcome. That argument is why the `trade-study-report` skill in Claude for Manufacturing ranks the sensitivity analysis as its most valuable part, while also calling it the part that most often gets skipped.